**Q: My dashboard watches `updated_at` and `content_scan` on each Claude Enterprise plugin, yet it missed a version that's being held for scanning. Why?**

Neither plugin-level field is reliable for that case. While a version waits for its content scan, meaning it is stored but not served, the plugin's own `content_scan` doesn't describe it. Storing the version also might not change the plugin's `updated_at`.

Read the version itself through the Plugins API. The waiting version is normally the newest one, which `latest_version_id` points to:

```
GET /v1/organizations/plugins/{plugin_id}/versions/{version}
```

The `content_scan` on that version holds its result. In the Java and PHP SDKs the fields are `contentScan` and `updatedAt`, and in the C# and Go SDKs they are `ContentScan` and `UpdatedAt`.